**The rotated event holds two credential IDs**

`ccr_agent_proxy_credential_rotated`, recorded when a Claude Tag Bundle credential's secret is replaced outside the API, has two ID fields. `previous_credential_id` is the credential's `id` before the change, and `credential_id` is its `id` afterward. The Activity Feed events `ccr_agent_proxy_credential_created`, `ccr_agent_proxy_credential_updated` and `ccr_agent_proxy_credential_deleted` identify the credential through `credential_id`. The Claude Tag API is in beta for Claude Enterprise organizations only.